**Was a spend limit changed in the Console or through the Admin API?**

To tell whether an org-level spend limit was created, changed or removed in the Claude Console or through the Admin API, read the matching record from `GET /v1/compliance/activities` in Anthropic's Compliance API. Console changes are marked `"console"`, Admin API changes are marked `"admin_api"`, and a third value, `"unspecified"`, also exists. The marker is the optional, nullable `request_source` field, found on `platform_spend_limit_created`, `platform_spend_limit_updated` and `platform_spend_limit_deleted` activities.